While debugging a failed login exchange in Anthropic's Python SDK, a platform engineer named Tomasz wants the error message to include whatever the server sent back. He also plans to store the access token as a plain string on a new object. His worry is that a traceback or a printed object could show the token.

The `CLAUDE.md` file in anthropics/anthropic-sdk-python, which gives context to human and AI contributors, addresses this directly: keep secrets out of exceptions, logs, and reprs. A repr is the text that Python shows when it displays an object. The guide names two tools for the job. Bodies returned by a token endpoint are redacted with `_redact_body`, and tokens are held in `SecretStr`. Tomasz therefore runs the response body through `_redact_body` before it reaches his exception, and he changes the token's type to `SecretStr`.